Small but real improvements to a Claude-powered app can be invisible to its eval when they are smaller than the chance variation in the score. Writing a bigger patch does nothing to that variation. Running every case more times, or enlarging the set of cases, is what shrinks it. During eval hill-climbing these two options are put to the user when no single failure behavior is costly enough to measure, since they are how the noise floor comes down.